Step 3 of the procedure-coding skill, titled "Output," defines what Claude returns once its tool calls are finished. The skill, which lives in Anthropic's anthropics/healthcare GitHub repository and assigns CPT and HCPCS Level II codes from encounter documentation, asks for only the codes that belong on the claim. Those codes are written one per line with no other text, and each code is listed once.